A developer named Tomás is adding a Stop button to a desktop code assistant. It launches a local Model Context Protocol (MCP) server as a process and talks to it over STDIO. His first draft kills the whole process, which also ends three unrelated requests.

SEP-2575 ("Make MCP Stateless", Final, created 2025-06-18) gives him a narrower tool. On STDIO, the client MUST cancel an in-flight request by sending a `notifications/cancelled` notification that references the request ID. The explicit message is needed because STDIO has a single shared channel, with no per-request stream to close. HTTP clients cancel by closing the request's SSE response stream instead. Tomás should remember the JSON-RPC ID of each request he sends and have Stop send the notification for that ID alone.

Later protocol changes are not reflected in SEP-2575; the current MCP specification is authoritative.